A plain name or a GUID fails to match an AD FS relying-party trust when entered as the access-token audience in Claude Desktop on 3P, because a value lacking a scheme goes out as `https://<value>`. The remedy starts in AD FS: give the trust an identifier of the form `urn:…` or `https://…`. That identifier then goes into the `inferenceIdpOidc` object (version 2.7032.0 and later), which causes users to sign in again. The field, meant only for `bearerTokenType` set to `access_token` and providers supporting RFC 8707, is `resource`.